For Claude to work with a self-managed GitHub Enterprise Server instance through GitHub tooling during a Claude Code session on your own machine, log the `gh` CLI in to that host:

```bash
gh auth login --hostname github.example.com
```

Once authenticated, `gh` commands are available to Claude there. This route stands in for the GitHub MCP server, which is not supported with GitHub Enterprise Server instances. Claude Code's GitHub Enterprise Server support covers Team and Enterprise plans.